**Beta token** on an MCP tunnel's page in claude.ai marks the tunnel as a research preview tunnel. Two other signs identify the same kind of tunnel: a **Beta** badge, or a page that lacks a **Connect tokens** section. Any one of the three is enough. If you already have such a tunnel in Claude Enterprise, read the guidance called Upgrading from research preview before you replace its connect token, the credential that the tunnel client reads at startup.